**Two similar error names are confusing me: invalid versus unusable token. How do they differ?**

Both are 400 codes from the Resumable Messages beta on the Claude API, found in `error.details.error_code`, and they call for different fixes.

`resumption_token_invalid` means the resumption token is malformed or wasn't issued by Anthropic. Send the token unchanged, exactly as you received it.

`resumption_token_unusable` has three possible causes: the token expired, the request falls outside the token's scope, or the API can't use the token. If scope is the problem, resend the request from inside the scope. For the other causes, continue without that token: retry an earlier resuming request whose token hasn't expired, start the turn again, or prepare the turn and ask Claude to continue with a `user` message.